**`web_search` and `web_fetch` in Managed Agents environments**

`web_search` and `web_fetch` are the web tools in the Claude Managed Agents (beta) agent toolset. Both execute on Anthropic's servers, whether the session uses a `cloud` environment (Anthropic runs the container) or a `self_hosted` one (you run it). Their traffic therefore never passes through your VPC or firewall. To limit them, either turn them off or restrict each tool with `allowed_domains` or `blocked_domains`.